Cleanup code in a library catalog vendor's verifier deletes every public key except the newest one. A colleague asks what happens to signed statements saved months earlier, and whether old and new keys take turns signing.

For the Access Transparency transparency log (beta, Claude Platform Compliance API), a key rotation is a cutover. Starting at some checkpoint, which is the log's signed statement, the new key signs in place of the one it replaces. In a planned rotation, the new key shows up in `log_keys` from `GET /v1/compliance/transparency_log/keys` before it has signed anything, and the earlier keys remain in the list. That is why a checkpoint saved before the rotation continues to verify.

The cleanup step should be removed so that the verifier works from the whole key set, choosing a key by the `key_hash` at the start of each decoded signature.